`ListEnvironments` and `GetEnvironment` are the two read actions for environments in the `aws-external-anthropic` AWS IAM namespace on Claude Platform on AWS. `ListEnvironments` authorizes `GET /v1/environments`. `GetEnvironment` authorizes reading one environment and its work items:

```text
GET /v1/environments/{id}
GET /v1/environments/{id}/work
GET /v1/environments/{id}/work/{work_id}
GET /v1/environments/{id}/work/stats
```

Listing the work of a given environment therefore depends on `GetEnvironment`, while `ListEnvironments` applies to the list of environments themselves.